**Q: My boss keeps asking how our products are doing in Google Merchant Center and whether our prices are in line. What kind of numbers can I get out of the Markifact plugin in Claude?**

The Google Merchant Center by Markifact plugin has a skill for this called `google-merchant-center-reports`, which reports on Google Merchant Center performance through Markifact. For how products are doing, it covers product clicks and impressions. For pricing, it covers price benchmarks and price suggestions. It is also used for best-selling products and brands. If you later decide to change a price after seeing those reports, the plugin's `google-merchant-center-products` skill is the one that updates product data such as prices.